At an architecture practice, staff upload all sorts of material to Claude: written proposals, cost spreadsheets, slide decks for clients and exported drawings. The office's systems manager is writing a short internal guide and wants to list the kinds of files whose markings, such as Confidential, he can look up afterward.

Four file types are covered. In a beta announced on Dec 9, 2026 for eligible Claude Enterprise organizations, the Compliance API shows the Microsoft Purview sensitivity labels of Word, Excel, PowerPoint, and PDF files. It does so for files that members upload to a chat or to a project.

His guide can therefore say that a labeled Word proposal, Excel workbook, PowerPoint deck or PDF falls within the beta, whether a member adds it to a chat or a project, provided the practice's Enterprise organization is eligible.